Working on her own as a freelance science writer, Marta wants Claude to look things up in resources such as PubMed and UniProt while she drafts an article. She has only ever used Claude in a browser and doesn't know where to begin.

What she needs is ToolUniverse, an integration that gives Claude 600+ vetted scientific tools. It comes as a desktop extension, so an individual Claude user installs it from inside the Claude Desktop App:

1. Download the Claude Desktop App.
2. In the app, open Settings > Extensions.
3. Click "Browse extensions".
4. Click "ToolUniverse".
5. Click "Install".

Members of a Team or Enterprise organization follow the same five steps. If their organization restricts desktop extensions with an allowlist, an Organization Owner has to add ToolUniverse first.